**Surely a delete through Claude's Compliance API is a soft delete that an admin can reverse? We removed the wrong project files with a cleanup script.**

It can't be reversed through the Compliance API, Anthropic's API for retrieving an organization's activity records and content. The API has no way to bring back content in any of these cases:

- content deleted through the Compliance API itself, as your script did
- chat content that a user deleted in claude.ai
- content removed by your organization's retention policy
- deleted remote sessions (sessions that ran in the cloud)

For future cleanup runs, put an export step ahead of the delete step. Anything you want to keep has to be exported while it still exists.